`builtinBrowserEnabled` was the condition for a change to page pictures in Claude Desktop v19.56994.1 (2026-12-22), for third-party (3P) deployments. Where the setting is on, the pictures of pages that Claude takes in the built-in browser became larger, so Claude reads small text better. Pictures of wide pages use more tokens, which the model provider bills.